A chat alert that Viktor set up for plugins flagged over leaked passwords has been quiet since his last SDK upgrade. Nothing crashed and the logs are clean, which made the problem easy to miss. His TypeScript check looks like this:

```ts
if (content_scan.reason === 'credential-exposure') notifyTeam();
```

Version 1.21.0 of the Anthropic TypeScript SDK, released on 2026-12-14, changed this plugins field. `content_scan.reason` became an enum, a fixed set of values, and those values changed from kebab-case (hyphens) to snake_case (underscores). Code that compares the old strings stops matching, with no error. The corrected check, with his own `notifyTeam` function, is:

```ts
if (content_scan.reason === 'credential_exposure') notifyTeam();
```

Since the spelling change covers the field's values generally, Viktor also searches his code for every other hyphenated string compared against `content_scan.reason`.